# Two engineers on a mockup that vanished from a Claude Managed Agents session

**Priya:** The design-review agent discussed the homepage mockup on Monday. Now it works as though the image was never in the session.

**Tomás:** How was the mockup sent?

**Priya:** As an `image` content block with the `url` source type, since the file is hosted online and that avoided base64.

**Tomás:** Then look at the **Capabilities** page in the Claude Console. An organization admin can switch off **Allow images and PDFs by URL** there. It starts out on, so your URL worked at first.

**Priya:** It is off now, but I sent the mockup before anyone touched it.

**Tomás:** The timing gives no protection. While the setting is off, a Claude Managed Agents session proceeds without any image or PDF that has a `url` source, and earlier ones are included.

**Priya:** The agent can still use web fetch, which is why I doubted that a setting was involved.

**Tomás:** Web fetch has an independent setting on the same page. Web search and the MCP connector do too.

**Priya:** If the admin re-enables it, does the mockup return?

**Tomás:** It does not. A dropped file stays dropped, and you have to send it again in a new message. A change to the setting may also need up to an hour to apply. Sending the mockup as base64 or as a Files API `file_id` works whichever way the setting is turned.

**Priya:** Does our Amazon Bedrock workload have this switch?

**Tomás:** No. It is offered only on the Claude API, Claude Platform on AWS, and Claude Models on Google Cloud (Anthropic managed). Amazon Bedrock accepts only base64 image sources anyway.